**I've gone through the card, battlecard, win-loss and deal tools in the Klue connector for Claude. Is anything left over?**

Three tools in the Klue connector's Claude marketplace listing fall outside those four groups:

```
klue-answers_match-smart-answers
klue-content_search_klue_content
klue-content_report_data_gap
```

The first, `klue-answers_match-smart-answers`, is the only listed tool with the `klue-answers_` prefix. The other two, `klue-content_search_klue_content` and `klue-content_report_data_gap`, share the `klue-content_` prefix with the connector's win-loss transcript and report tools. Klue's listing gives these three tools by name only and does not describe their inputs or behavior.